The on-call engineer for a weather-alert app sees one event marked Pending in the 9 a.m. Access Transparency report and wonders whether to open an incident or rerun something by hand.

Neither is needed yet. In `axt-verify`, Anthropic's verifier for the beta Access Transparency transparency log, Pending means the event's index lies beyond the latest published checkpoint, the signed statement that commits to the log's entries so far. That is normal for a short time after an event appears.

The scheduled `axt-verify run` command handles it. It records the event, verifies it on a later run once a checkpoint covers it, and in the meantime reports it without failing, so the exit status can still be `0`. The patience has a limit: if covering the event takes longer than 24 hours, `run` fails it, which is a verification failure with exit status `1`.